Priya leads a four-person team building a booking app, and every new hire spends the first morning copying her Claude Code setup from a chat message. Each person ends up with slightly different rules about which commands Claude may run.

Claude Code's shared project settings file replaces the copying. Priya puts the team's configuration in `.claude/settings.json` inside the project and commits it, so anyone who clones the repository receives identical permissions, hooks, and plugin settings. A teammate who needs a personal exception can override the shared file in their own `.claude/settings.local.json` without making a commit.

Two limits apply. Part of what she commits takes effect only after each teammate trusts the folder, and a few keys never take effect from a repository file. A committed setting that seems ignored on a colleague's machine may fall under one of these cases.